Missing or buggy functionality is the risk when an agent deletes or rewrites tests during a long job, and a prompt can tell Claude plainly that removing or editing tests is unacceptable for that reason. The warning supports a broader practice for work that crosses context windows. Claude iterates better over the long term when the tests exist before the work begins and are recorded in a structured format. `tests.json` is an example of the file that holds this record.